For a comprehensive strategic brief that combines a financial view with a talent view, the chief of staff agent example in Anthropic's claude-cookbooks repository supplies a dedicated custom slash command. This Claude Agent SDK example keeps the definition in its `.claude/commands` folder, and the command that coordinates the two kinds of analysis is named `strategic-brief`. The full path within the repository is:

```
claude_agent_sdk/chief_of_staff_agent/.claude/commands/strategic-brief.md
```